To share the access bundles attached to one Slack workspace or channel with other workspaces and channels, an admin opens that page's menu in Claude Tag admin settings and picks "Copy settings to…". To view or manage the Slack connection, the place to go is Connected apps, the section at the top of those settings. The Claude Code 2.1.334 changelog lists both as new.